Ben, a technical writer, saved his template for release documentation so that Claude Code would pick it up on its own. He asks for a draft, and the result looks plausible, but he cannot tell whether Claude used his template or simply guessed a similar layout.

What Ben saved is a Claude Code skill: a `SKILL.md` file whose description Claude compares with each request to decide whether to use it. There is a visible sign when that happens. Once Claude matches a skill to the request, the skill can be seen loading in the terminal. On his next documentation request, Ben watches the terminal output. Seeing his template skill load there tells him that Claude matched it to what he asked, so he does not have to infer it from the draft.